**Timeline: How Claude Skills Expanded**

**October.** Anthropic introduced skills, a method for teaching Claude repeatable workflows shaped around how someone works.

**December 18, 2025.** Anthropic announced three additions meant to make skills easier to deploy, discover and build. Admins gained organization-wide skill management, a directory of partner-built skills opened, and an open standard was published so that skills could work across AI platforms.

**Organization management from that date.** On the Claude Team and Enterprise plans, admins could provision skills centrally through Admin Settings. Any skill provisioned this way arrived enabled by default for every user, although each user kept the ability to toggle individual skills off. Anthropic presented this as a balance: teams share consistent, approved workflows, and individuals still customize their own experience.

**Developer routes listed in the same announcement.** For Claude Code, Anthropic named two ways to add skills: installing them from the plugin directory or checking them into a repository. For the Claude Developer Platform, which is the API, the entry point was the `/v1/skills` endpoint.

Read in sequence, the October release established what a skill is, and the December update concentrated on getting skills to more people, through admins inside an organization, through partners who build them, and through other AI platforms that adopt the standard.